**Where readings and derived values go in ASM output**

A value read directly by an instrument and a value computed afterward do not share a location in Allotrope Simple Model (ASM) JSON. Derived values belong under `calculated-data-aggregate-document`, while direct readings belong under `measurement-document`. Keeping the two kinds apart is a requirement of `instrument-data-to-allotrope`, the lab file conversion skill in the bio-research plugin of Anthropic's anthropics/knowledge-work-plugins repository.